**Data model question: one Managed Agents session per user, per message, or per conversation?**

The chat quickstarts for Claude Managed Agents (beta) all choose the conversation as the unit. A session is a running agent instance, and it holds the transcript server-side. The three apps in `anthropics/claude-quickstarts` express the link in their own framework's terms:

- The Chat SDK app, built with Vercel's Chat SDK, makes each conversation one persistent session.
- The assistant-ui app treats sessions as its thread list.
- The CopilotKit app relies on the AG-UI adapter for Claude Managed Agents, which maps each chat thread to a managed session.

If you follow any of these samples, a conversation or thread in your UI corresponds to a session.